An engineer on a parcel tracking assistant is sketching a sequence diagram. She knows Claude can write a small program that loops over thirty tracking numbers and calls her carrier lookup for each one. She doesn't know where that program runs, or what it does while a lookup is in flight.

The Claude API feature is programmatic tool calling, in which Claude composes tool calls into a script. That script runs in the code execution container. Each time it invokes a tool, three things happen in order: the container pauses, the call executes, and the result is handed back to the running code rather than to Claude's context. The script then carries on with normal control flow.

For her diagram, thirty lookups mean thirty pauses of the container, each followed by a result flowing into the script. A single arrow at the end carries the final output to Claude.